Sensitivity analysis in the dcf-model skill of Anthropic's anthropics/financial-services repository consists of three tables, which Claude is told to build at the bottom of the DCF (discounted cash flow) sheet. WACC vs Terminal Growth shows how enterprise value responds to the discount rate (the weighted average cost of capital) and to perpetuity growth. Revenue Growth vs EBIT Margin shows the impact of top-line growth and operating leverage. Beta vs Risk-Free Rate shows sensitivity to the components of the cost of equity.